**So I upload my differential expression tables for two conditions. What comes back from Claude? Just a text summary?**

You get more than a summary. Claude examines the datasets, runs pathway enrichment analysis (finding pathways or gene sets that are enriched in a condition), and creates visual representations of the gene expression patterns, such as heatmaps. It also identifies the key biological processes enriched in each condition. In a Claude Academy example comparing adult and pediatric liver parenchymal cells, Claude described the pediatric samples as showing strong developmental programs and active tissue remodeling, and the adult samples as showing mature metabolic specialization, including CYP450s and lipid and glucose metabolism.